`input_json_delta` fragments, the partial JSON strings that a Claude Messages API stream sends for a `tool_use` block's `input`, can be accumulated and then parsed as JSON once the `content_block_stop` event arrives. Two kinds of tooling help: a library such as Pydantic, which does partial JSON parsing, or the Anthropic SDK's streaming helpers. In the Python and TypeScript SDKs, the helpers additionally give access to the parsed `input` incrementally while it streams.